A `done` flag in a C# Claude Managed Agents (beta) stream loop records whether the turn really finished. It starts false and turns true on a terminated event or on an idle event whose stop reason isn't requires-action. The flag is needed because the event stream can end before the turn does. If enumeration completes with `done` still false, the client has to reconnect, which it can signal with an `IOException`.

```csharp
bool done = false;
await foreach (var e in stream.Enumerate())
{
    // set done on a final idle or a terminated event
    if (done) break;
}
if (!done) throw new IOException("The stream ended before the turn did; reconnect.");
```